A hiking-trail review site has a Python batch job and a TypeScript web server, and its developer guessed that both would import their Bedrock client from similarly named packages. The class name matches, but the import differs.

For Claude on Amazon Bedrock's `bedrock-runtime` endpoint, Python gets `AnthropicBedrock` from `anthropic`. TypeScript gets it as the default export of a separate package, `@anthropic-ai/bedrock-sdk`. Both examples call Claude Opus 4.6 through the US regional endpoint:

```python
from anthropic import AnthropicBedrock

client = AnthropicBedrock(aws_region="us-west-2")
message = client.messages.create(
    model="us.anthropic.claude-opus-4-6-v1",
    max_tokens=256,
    messages=[{"role": "user", "content": "Hello, world"}],
)
```

```typescript
import AnthropicBedrock from "@anthropic-ai/bedrock-sdk";

const client = new AnthropicBedrock({ awsRegion: "us-west-2" });
const message = await client.messages.create({
  model: "us.anthropic.claude-opus-4-6-v1",
  max_tokens: 256,
  messages: [{ role: "user", content: "Hello, world" }]
});
```

Claude Opus 4.6 doesn't support API version `2026-10-21` on Bedrock, so install `"anthropic[bedrock]<2"` and `@anthropic-ai/bedrock-sdk@0`.